# Which element should a Claude Code mod draw?

A Claude Code mod builds its interface from elements, and not all of them run on every surface. Choose by what you need to show, then confirm where it works.

**Formatted content.** Three elements work everywhere. `Link` takes an `href` and an optional `label`. `Code` draws a code block. `Markdown` formats text the way Claude's replies look. Give it content through the `text` prop, not `children`, and add a `key` when you pass `onLinkPress`.

**Typed or chosen input.** `Input` is a text field with props such as `key`, `label`, `placeholder`, `value`, and `submitLabel`. Enter sends its text to `onSubmit`, and `rows` of 2 or more allows several lines. `Select` is a dropdown. Both run in the terminal, the Desktop app, and VS Code.

**Graphics.**

| You want | Element | Surfaces |
| :- | :- | :- |
| A grid of colored cells, such as a heat map | `Raster` | Terminal |
| A picture | `Image` | Terminal, and Desktop with Claude Code v2.1.337 or later in the Code tab |
| An SVG document | `Svg` | Desktop, VS Code |
| A GPU-drawn backdrop over an `Svg` | `Shader` | Desktop |

Among these four, VS Code supports only `Svg`.

**Animation or pointer input.** Use `Client`, available in the terminal and Desktop. It is a region that a second file of your mod draws, and that file has no mods API. To tell your hooks something, it posts data, which they receive as a `ui.message` event. When it fails to load, draw, or run, they receive `ui.fault`, an event that requires v2.1.289 or later.